**Status line program input**

The status line program in Claude Desktop on third-party (3P), which prints the organization text above the message box, receives one line of JSON on standard input with the session ID, the model, and the session cost:

```json
{"session_id":"local_1f0c2a9e-7b3d-4c58-9a16-5e2d8b40c7f3","model":{"id":"claude-sonnet-5","display_name":"Claude Sonnet 5"},"cost":{"total_cost_usd":1.24}}
```

A field with no value is left out, so the program must handle a missing `model` or `cost`. Later versions can add fields, and the program should ignore any that it doesn't use. Don't build a file path from these values.